**Aren't MCP tunnels and self-hosted sandboxes two ways of doing the same thing? I'm trying to pick one.**

They answer different questions, and in Claude Managed Agents (beta) they are independent of each other. Self-hosting determines where the agent's code runs: tool execution moves from Anthropic-managed cloud sandboxes to infrastructure you control. MCP tunnels determine how Anthropic reaches MCP servers that live in your network.

Choose by what you want to control. If it's the location of execution, self-host the sandbox. If it's Anthropic's path to private MCP servers, use a tunnel. When you want execution and tool access both to stay inside your boundary, use the two together.